"Backup model in use" is a line that a pet-sitting marketplace's chatbot adds to its `system` prompt when it falls back from Claude Fable 5.1 to an older model, and the line never gets removed. The fallback turn looks harmless, but trouble starts once Fable 5.1 is back.

Fable 5.1 now receives thinking blocks minted under the old text, so the Claude API's prefix check, which requires the conversation before a block to be unchanged, fails. A prompt that depends on which model answered last fails the same way. The pattern is `system_rerendered`, or `tool_set_changed` or `tool_schema_changed` when tools were re-rendered.

The break appears on the first Fable 5.1 turn afterward. After a downgrade, the older model's turn in between reports only the model drop. Keep the `system` text that Fable 5.1 saw unchanged, and deliver mid-conversation notices as appended `role: "system"` messages.